A Messages API refusal of async tools, for a thread's model or for the organization, appears as `model_request_failed_error` on the stream of a running Claude Managed Agents (beta) session. Start by interrupting the agent, which ends its open scripts. Next, create a new session without async tools. If the model is the cause, the new session can instead use a model that supports async tools.